**Ultrareview on a checkout without refs**

Ultrareview, the research preview cloud code review that Claude Code launches with `/code-review ultra`, won't run on a git checkout that has no branches or other refs. One example is a detached HEAD produced by fetching a URL and then checking out `FETCH_HEAD`. Claude Code refuses the review in that state and suggests that you create a branch first.